A hospital supply company's IT lead, Priyanka, has a purchasing team and a warehouse team, both using Claude. The purchasing staff want Claude linked to an outside app they work in daily, while the warehouse staff have no use for it. She wonders whether the choice has to be all or nothing.

It does not, provided the company is on a Claude Enterprise plan. Custom roles on Enterprise plans cover connectors, the links between Claude and apps such as Asana. For each custom role, an admin makes two choices: which connectors are available, and which individual tools on those connectors the role's members can use. Priyanka can make the connector available in the purchasing team's role, pick the specific tools its members may use, and leave it unavailable in the warehouse role. Both choices are made in Organization settings > Roles.